A routing written for a different revision than the one being quoted is never priced from, at any rung; it appears on the internal sheet only as superseded and not used. One that records no revision at all can still be used, provided it carries the label "routing revision not recorded — confirm it is current for Rev X". What fully qualifies is a routing matching both the part and the quoted revision, with a citation to its file and row or record. These conditions define rung 1 of the hours ladder in Anthropic's Claude for Manufacturing `quote-build` skill.